**Q: If I post a draft through Jetpost and my teammates respond, my understanding is that Claude can see their feedback and carry on from there. Correct?**

That matches what the plugin's listing in the Claude marketplace says. In Jetpost, teammates reply, comment and edit in the same note, so the responses sit with the draft. The listing states that Claude can read the replies and pick up where the thread left off. Among its suggested prompts is one for asking Claude about team feedback: "What did my team say about the launch note?"